**Archive Service Account and live federation rules**

The Claude API's beta Archive Service Account endpoint refuses to archive an account that is still in use by a federation rule. If any live rule, meaning one that has not been archived, targets the service account, the request is rejected with HTTP 400. Issuer archival behaves the same way. There are two ways to clear the block: archive those federation rules first, or change their target to another service account. After that, send the archive request again.